**Logging Write and Edit calls after they finish**

To record file creations and changes once they complete, a Claude Agent SDK agent can run a script after the Write and Edit tools. The Claude Cookbook chief of staff example logs operations on financial reports this way for audit and compliance. It points one matcher per tool at `report-tracker.py` in `.claude/settings.local.json`, under the hook event `PostToolUse`:

```json
"hooks": {
  "PostToolUse": [
    {"matcher": "Write", "hooks": [{"type": "command", "command": "$CLAUDE_PROJECT_DIR/.claude/hooks/report-tracker.py"}]},
    {"matcher": "Edit", "hooks": [{"type": "command", "command": "$CLAUDE_PROJECT_DIR/.claude/hooks/report-tracker.py"}]}
  ]
}
```